**Q: I've worked with OAuth for years, and I assume a Zoom 403 gets the same treatment as a 401: refresh the token and retry. Correct?**

Not according to the common-fixes table in the partner-built Zoom plugin (anthropics/knowledge-work-plugins), which gives the two Zoom REST API errors different remedies. For a 401 Unauthorized, the thing to check is token expiry, and the fix is to refresh the access token. For a 403 Forbidden, the thing to check is scopes, and the fix is to add the required scopes in the app config. The plugin's status-code table describes 401 as "Authentication failed" and 403 as "Permission denied". Besides missing scopes, it lists a user lacking permission and shared access not being granted as common causes of a 403, and suggests checking the user role.